**Effort levels are taken seriously by Claude Sonnet 5**

The Claude API effort parameter, which balances intelligence against token spend, is respected strictly by Claude Sonnet 5, above all at the low end of the scale. Running at `low` or `medium`, the model limits its work to what was asked and does not extend past the request. Latency and cost both benefit. When complex problems receive shallow reasoning, the better remedy is raising effort to `high` or `xhigh`, not writing prompts that work around the lower setting.